# Questions and answers: where Claude Desktop on 3P settings live

Claude Desktop on third-party (3P) pairs the standard Claude Desktop app with a managed configuration that activates third-party inference mode.

**How many ways can the configuration reach a device?**
Three: through the Enterprise Admin Console, through an MDM (mobile device management) profile, or through a bootstrap server.

**Which one puts the whole configuration on the device?**
The MDM profile does. It is exported as a `.mobileconfig` or `.reg` profile, or as the Linux configuration file.

**Can one MDM profile give two devices different values?**
No. Every device a profile targets receives the same settings, so differing values call for separate profiles per device group.

**Which one deploys no profile?**
With the Enterprise Admin Console, devices get only the app, which downloads each user's configuration at sign-in with a work account. Administrators edit the settings in a browser, in a console that Anthropic hosts, and vary them with permission policies per group of users.

**What does Anthropic store in the console model?**
It stores the user list and the saved settings. Conversations remain on the device, and the organization's inference provider remains the only destination for prompts.

**What does a bootstrap deployment place on the device?**
Devices receive a minimal profile with only the bootstrap keys: `bootstrapUrl`, and optionally `bootstrapOidc` or request headers.

**Who runs the bootstrap server?**
The organization does. It is an HTTPS endpoint that holds the settings and returns each user's configuration at sign-in. Its response is keyed to the signed-in user, whereas the console varies values by user group and MDM varies them by device group.